**Is forty cases enough before migrating a Claude app to a new model?**

Before switching models or rewriting a prompt, a team wants a first measurement of its Claude app and has collected forty realistic inputs. There is no need to hold off until hundreds exist. Forty sits inside the recommended span for a first eval's input set, which runs from roughly fifteen to a hundred cases, and the team remains free to grow the set afterwards. If the team already plans repeated rounds of improvement against this eval, it should also check that the set can resolve the gain it hopes to see.